**Paragraph two of a Claude-written report disagrees with paragraph six. Do I have to throw it out and regenerate from scratch?**

Not necessarily. Try iterative refinement, where Claude's output becomes the input to a follow-up prompt asking it to verify or expand on its previous statements. This second pass can catch and correct inconsistencies like the one you found. A follow-up might look like this:

```text
<report>
{{REPORT}}
</report>

Verify the statements in this report and correct any inconsistencies between them.
```

Here `{{REPORT}}` holds Claude's earlier text. Iterative refinement is one of the advanced techniques that Anthropic recommends for reducing hallucinations, meaning false or context-contradicting output. It can fix errors but offers no guarantee, so confirm critical facts independently, especially before a high-stakes decision.